Working in a Google document, spreadsheet, or slide deck at the same moment that Claude edits it, in a pane next to the conversation, takes different connectors from the one for Google Drive. Drive covers finding, uploading, and sharing files. Live editing, the creation of new Google files, and the handling of comments and suggestions (in Google Docs) belong to three separate connectors in Claude: Google Docs, Google Sheets, and Google Slides.